A brewery's batch-planning agent on Claude Sonnet 5.5 has two kinds of helpers: a function of its own that opens valves on the fermentation tanks, and Anthropic's code execution tool for yield arithmetic. The developer wants to resend recorded Messages API requests to learn whether earlier reasoning survives (the preserved-thinking check), and he worries about a tank draining mid-test.

The valves stay shut. Replaying a captured request never runs the application's own tools, since their results are already written into the captured messages. The risk lies with server-side tools, meaning web search, code execution and MCP connectors: these execute again on the API side whenever the model calls them. Setting `tool_choice` to `none` prevents such calls, and `drop_block_probe.py` sets it on every request with tools. Each replayed request to `/v1/messages` is still billed.